**"Login timeout. Please sign in again."**

In Claude for Government, this error can appear right after a person signs in at the agency's identity provider. A SAML response can produce it by arriving outside its validity period or by naming the wrong audience. To fix it, check the clock on each identity provider server that the agency runs, and set the audience in the provider to the tenant's **SP Entity ID / Audience** value.